A developer tuning a Claude-based real-estate listing writer gets a puzzling result. Her latest prompt scored lower on the listings she had been examining and higher on those she had set aside. Each listing was run only a few times.

The Claude API skill's hill-climbing workflow (`/claude-api hillclimb`) calls the examined cases the train split, the set-aside cases the test split, and repeated runs of a case reps. Train down with test up is treated as noise at low rep counts. The change is kept only if the same pattern repeats on a second run, so she reruns the eval before deciding.

A related rule settles even results: on a tie between rounds, the later round is preferred. If her third and fifth rounds tie, the fifth is the one to pick.